**Pushing new images is only half of the job**

Building images from the new archive, tagging them with its release number and pushing them doesn't guarantee that a Kubernetes cluster will run them. Self-hosted Claude Managed Agents keeps running the old images if a copied values file still points there, and a successful Helm result won't reveal the problem. Search each copied values file, server and sandbox, for three settings and update whichever are present: `image.tag`, `image.reference` and `image.references`.